A ferry operator's Java backend has Claude answer passenger questions about luggage rules. One engineer wired up monitoring by hand in the `main` method and assumed that the library would supply whatever carries trace context along with requests.

That assumption fails for OpenTelemetry for Java: when it is built in code, it registers no propagator. A global setup for tracing the Anthropic Java SDK therefore sets two things on `OpenTelemetrySdk.builder()`. The first is the tracer provider, passed to `.setTracerProvider(...)`. The second is the W3C trace context propagator, passed to `.setPropagators(...)`:

```java
OpenTelemetrySdk.builder()
    .setTracerProvider(tracerProvider)
    .setPropagators(ContextPropagators.create(W3CTraceContextPropagator.getInstance()))
    .buildAndRegisterGlobal();
```

Here `tracerProvider` is an `SdkTracerProvider` built earlier. The engineer adds the missing `.setPropagators(...)` line and keeps the whole block ahead of the first Claude call that should be traced.